A company name that resolves successfully in S&P Global data is not necessarily a live business. Convoy closed in October 2023 and still resolves, but no new activity will ever appear for it. Defunct companies like this are flagged in `references/sector-seeds.md`, which is why that file needs a look before any company goes into a digest. The warning comes from funding-digest, the funding-round slide skill of the partner-built S&P Global plugin in anthropics/financial-services.